# Worked example: giving a Claude Code launcher a profile argument

An administrator wants Claude Code's background service and agent view sessions to start through `/opt/corp/launcher` with the arguments `--profile cc`. The tool is `CLAUDE_CODE_PROCESS_WRAPPER`, which needs Claude Code v2.1.208 or later and has no effect on Windows.

**The value.** The launcher's arguments go after its absolute path, separated by whitespace:

```json
{
  "env": {
    "CLAUDE_CODE_PROCESS_WRAPPER": "/opt/corp/launcher --profile cc"
  }
}
```

A profile name containing a space would need double quotes around it. Single quotes would fail to group it, because Claude Code treats them as plain characters. The `processWrapper` setting (v2.1.210 or later) takes this same format.

A leading `[` switches parsing to a JSON string array. In a settings file the array sits within a string, so its quotes are escaped:

```json
{
  "env": {
    "CLAUDE_CODE_PROCESS_WRAPPER": "[\"/opt/corp/launcher\", \"--profile\", \"cc\"]"
  }
}
```

**The script.** The launcher's arguments arrive ahead of the Claude Code command, so the script strips them and leaves the rest untouched:

```bash
#!/bin/sh
if [ "$1" = "--profile" ]; then
  profile="$2"
  shift 2
fi
# Your organization's setup for "$profile".
exec "$@"
```

After `shift 2`, nothing may be reordered, swallowed, or appended. The script also shouldn't rely on the spelling of Claude Code's flags, which can be `--flag value` in one version and `--flag=value` in another.

**The restart.** A service or session that is already running read the variable once when it started and still launches unwrapped processes. The administrator runs `claude daemon stop --any`, lets a command such as `claude agents` start a wrapped service, and restarts open `claude` sessions.